The checkout page of an online bike shop calls Claude to write a short order summary. Its developer gave the HTTP client a five-second limit, and is surprised when a failing call hangs for more than fifteen seconds before an error appears.

This is how retries work in the Claude API PHP SDK. Each attempt that times out is tried again, so wall-clock time can reach the timeout multiplied by (`maxRetries` + 1), plus backoff, the pauses between attempts. With the setup below, that is 5.0 × 3 = 15 seconds before backoff is counted.

```php
use Anthropic\Client;
use GuzzleHttp\Client as GuzzleClient;

$client = new Client(requestOptions: [
    'transporter' => new GuzzleClient(['timeout' => 5.0]),
    'maxRetries' => 2,
]);
```

Once the attempts are used up, the call throws `Anthropic\Core\Exceptions\APIConnectionException`. The shop can catch that class, and can lower the timeout or `maxRetries` to shorten the worst case.